**Opening conversations ahead of time backfires**

Hoping to make a trip-planning app feel faster, a developer opens an agent conversation whenever a test user loads the page, before anything is typed. Most testers wander off, and soon the real conversations stall whenever the agent tries to run a command.

On the development-only Docker Compose stack of self-hosted Claude Managed Agents, this habit is costly. The stack has 10 workers, each running one session's sandbox container at a time. A session takes a free worker when it is created, not when its first message arrives, and a session that never gets a message keeps its worker for up to an hour. Ten abandoned page loads can therefore fill the pool.

Create a session only when there is a message to send, and archive each unused one with the `ant` CLI:

```bash
ant beta:sessions archive --session-id <session-id>
```